MCP servers that share a namespace with the Helm release of a Claude Enterprise MCP tunnel are allowed by a default rule of the chart's egress policy, until you list your first server. From then on the default rule is gone, and those servers need entries like any other. An entry looks like one of these:

```yaml
- {labels: {app: docs-mcp}, namespace: docs, port: 8080}
- {cidr: 10.0.12.7/32, port: 9000}
```

The list lives at `networkPolicy.egress.mcpServers` in `values.yaml`.